Before passing a meeting UUID to the Zoom REST API, check its slashes. A leading `/` or a `//` inside the value means that it has to be encoded twice. The requirement covers those particular UUIDs, which are not the same thing as a Meeting ID. This rule is called UUID double-encoding, and it is one of the critical discoveries listed in `build-zoom-rest-api-app`, a skill in the Zoom plugin of `anthropics/knowledge-work-plugins`.